**One call, two model runs**

Lucía's news-digest app sends a single Messages API request that uses a server tool, yet her trace shows two child entries for the model. She suspects her code is sending duplicates.

The trace can look like this without any duplicate call. The Claude API emits an OpenTelemetry span named `anthropic.model_request` for each model request, and a model request is one run of a model. One API request can contain several of them, for example one before and one after the API runs a server tool.

The span comes from the API, both for Messages API requests and for Managed Agents sessions. Its kind is `INTERNAL` and it has no children. To count the calls her app made, Lucía should count request spans such as `anthropic.messages.create`; to count model runs, she counts `anthropic.model_request` spans.